# Design note: tools, MCP and failure handling in a Ruby agent service

This note records which anthropic-sdk-ruby releases a Ruby agent service depends on, and which of those features were beta.

**MCP connectivity.** MCP is the Model Context Protocol, and MCP tunnels were a beta feature when 1.75.0 (2026-09-30) extended them. That release added a `transport` object to Tunnel, which is read-only, so the service displays it and never tries to set it. It also returned the relay `token` in the create response. Because the token is one-time, the service captures it in the code path that creates the tunnel.

**Tool definitions.** Inline tool definitions and MCP tool-list pinning were added in 1.73.0 (2026-09-22), both in beta. The same release gave the tool runner `compact_before_next_turn()`.

**Sessions.** For Managed Agents, 1.70.0 (2026-09-10) supplied auto mode tool permissions and let sessions mount public GitHub repositories with no `authorization_token`. That allowance covers public repositories.

**Failure handling.** The service distinguishes three outcomes:

- A web_fetch call that reports `content_too_large`, an error code added in 1.70.0.
- A Managed Agents session idle event with the refusal stop reason, where the service reads `stop_details`. Both came in 1.75.0.
- A Managed Agents session error carrying one of the repository error types from 1.75.0.

**Not used yet.** Version 1.70.0 also added `external_user_details` to user profiles along with the beta value `user-profiles-2026-09-04`.

**Decision.** The service requires 1.75.0 or later.